**Showing Claude solved cases to improve visual accuracy**

One way to raise accuracy on an image task is to show Claude a few solved cases first. For speedometer reading, that meant two sample images answered "You are going 70 miles per hour." and "You are going 100 miles per hour." ahead of the new image. The method is not guaranteed to work with images, so it should be tried on each use case. "Best practices for using vision with Claude," a Claude Cookbook notebook published May 8, 2024 and set to `claude-opus-5-5`, presents it as few-shot prompting.